Org-configured model restrictions came to Claude Code's model selection in version 2.1.187 (June 23, 2026). They were added to four ways of choosing a model: the model picker, the `--model` flag, the `/model` command and the `ANTHROPIC_MODEL` environment variable. Selecting a model that the organization has restricted produces a "restricted by your organization's settings" message.